For cards and payment links, a Claude user working with an Airwallex account has four tool names to know. Setting up a cardholder corresponds to `create_cardholder`, making a card to `create_card`, and activating a card to `activate_card`. A payment link corresponds to `create_payment_link`. Each of these is listed under Tools for the Airwallex plugin in the Claude marketplace on claude.com.